**Q: How can I check the wallet balances in TRES Finance against an outside reference from Claude Code? We have DeFi positions as well as plain tokens.**

The TRES Finance plugin for Claude Code has a skill for this, `tres-asset-balance-validation`. It validates wallet balances in TRES Finance against DeBank, and the comparison covers both token balances and DeFi (decentralized finance) protocol positions.

You get the results in two formats: an interactive HTML report and a PDF. Status badges mark the results, and there are six of them: match, minor, major, missing, untracked and position.